**Deciding which Microsoft 365 tools to fix after a failed check**

Not every tool with a missing Microsoft permission has to be repaired. After **Test permissions** reports gaps in Claude's Microsoft 365 connector on a Team or Enterprise plan, the admin sorts the affected tools: wanted ones stay, and unwanted ones go to **Blocked**. Keeping some leads to **Continue**, while blocking all of them ends with **Done**. This sorting happens in **Fix tool permissions**, which is reached through **Review errors** if it fails to appear on its own.